# Decision guide: which RBAC call to use in the Anthropic Rust SDK

Role-based access control (RBAC) for an organization is spread over four beta resources in the Anthropic Rust SDK (anthropic-sdk-rust). Every call below begins with `client.beta().organization()`.

**You are working on a group itself.** Choose `rbac_groups()`.

- For a new group, `create(RbacGroupCreateParams)` sends `POST /v1/organizations/rbac_groups`.
- To look at one group, `retrieve(RbacGroupRetrieveParams)` sends `GET /v1/organizations/rbac_groups/{rbac_group_id}`.
- To change one, `update(RbacGroupUpdateParams)` sends `POST /v1/organizations/rbac_groups/{rbac_group_id}`. These first three calls each return `BetaRbacGroup`.
- To see the groups, `list(RbacGroupListParams)` sends `GET /v1/organizations/rbac_groups` and returns `Page<BetaRbacGroup>`.
- To get rid of one, `delete(RbacGroupDeleteParams)` sends `DELETE /v1/organizations/rbac_groups/{rbac_group_id}` and returns `BetaDeletedRbacGroup`.

**You are working on who belongs to a group.** Choose `rbac_groups().members()`, where the verbs are `list`, `add` and `remove`.

- `list(MemberListParams)` is `GET /v1/organizations/rbac_groups/{rbac_group_id}/members`, returning `Page<BetaRbacGroupMember>`.
- `add(MemberAddParams)` is `POST` on that same path, returning `BetaRbacGroupMember`.
- `remove(MemberRemoveParams)` is `DELETE /v1/organizations/rbac_groups/{rbac_group_id}/members/{user_id}`, returning `BetaDeletedRbacGroupMember`.

**You want to inspect roles.** Choose `rbac_roles()`. A single `BetaRbacRole` comes from `retrieve(RbacRoleRetrieveParams)` at `GET /v1/organizations/rbac_roles/{rbac_role_id}`, and `Page<BetaRbacRole>` comes from `list(RbacRoleListParams)` at `GET /v1/organizations/rbac_roles`.

**You want one role's permissions.** Choose `rbac_roles().permissions()`. Its `list(PermissionListParams)` reads `GET /v1/organizations/rbac_roles/{rbac_role_id}/permissions` and returns `Page<BetaRbacRolePermission>`.

**You want to create, edit or delete a role.** The `rbac_roles()` resource has no method for that, as both of its methods only read.